**An old tutorial taught me `'type' => 'enabled'` with a token budget for Claude's thinking. Is that dead, dying or fine? Writing PHP.**

All three, depending on the model. For `thinking: ['type' => 'enabled', 'budgetTokens' => N]` in the Anthropic PHP SDK:

- **Fine:** on models older than Claude 4.6 it is the mode to use, with a budget of at least 1024 and less than `maxTokens`.
- **Dying:** on Claude Opus 4.6 and Claude Sonnet 4.6 it is deprecated.
- **Dead:** on Claude Fable / Mythos 5/5.1/5.2, Opus 4.7 and later, and Sonnet 5 and later it has been removed, and sending it returns a 400.

For the last two groups, write `thinking: ['type' => 'adaptive']`, which lets Claude decide for itself when and how much to think.